Whether an application should run a tool after a Claude API response depends on how that response ended. If Claude stopped because it wants a tool called, the right move is to execute the tool and carry on; the response marks this case with `stop_reason` set to `tool_use`. If the output never conformed to the developer's schema, nothing should be executed and the output should be thrown away; that case carries the `stop_reason` value `schema_enforcement_failed`.